To charge departments fairly, a university library's research assistant estimates cost from the requested model alone, Claude Fable 5.2. That method stopped fitting once refused requests began moving to other models.

The feature in use is server-side fallback, in which the API retries a request refused by a safety classifier. It is a beta (`server-side-fallback-2026-07-01`) on the Claude API and Claude Models on Google Cloud (Anthropic managed). Its pricing is defined for each attempt, meaning each run of the request on one model, and the response reports that billing. The chargeback code should therefore read the response.

Several details work per attempt. Each `max_tokens` limits only its own attempt's output. Prompt caches belong to one model, so the fallback model doesn't read the first model's cache. Token counting doesn't accept `fallbacks`, so advance estimates need a count with each model's ID.